Each eval pass for a board-game rules assistant takes most of an afternoon because the runner sends one request at a time. The developer plans to send many in parallel and, when a request fails, retry it immediately in a tight loop.

For eval hill-climbing (`/claude-api hillclimb`), where a Claude-powered app is changed and re-scored on a fixed eval, half of that plan is right. Concurrency should be maxed out, up to the rate limit, because the loop's cadence depends on how fast each pass finishes.

The condition is that retries back off with jitter, meaning they wait before trying again and the waits are randomized. Immediate retries are the hazard: in a shared-quota environment, maxed-out concurrency with a hot retry loop turns someone else's traffic burst into zero-scores in the eval. The developer should fix the retry behavior first and then raise concurrency.